`/cma-server/readyz` is the readiness path on each self-hosted Claude Managed Agents server pod on Kubernetes. A load balancer that reaches the pods directly must probe it on every pod and skip any pod that returns `503`, because traffic may go only to servers that are ready. A load balancer that sends traffic through the `cma-server` Service is already covered, since the Service routes only to ready servers.